**Design note: the Owner's part in replacing a beta MCP tunnel**

Replacing a Claude Enterprise MCP tunnel marked "This is a beta tunnel" takes seven steps in a fixed order: set up the new tunnel, add its connectors, move members, remove the old connectors, stop the old install, archive the old tunnel, and delete the old credentials. Several actions need an Owner, so the plan should reserve that person's time.

Before step one, the Owner or Primary Owner revokes the Tunnels API key if the install used one, through **Manage keys** under **Tunnels API** in **Organization settings > Tunnels**. Helm's release history Secrets record the key, which leaves it recoverable from the cluster until revocation. Each later use of such a key calls for another revocation.

Connector work comes in two visits. A replacement tunnel has its own domain, which changes every connector URL, so the Owner first adds the new connectors and leaves the old ones in place. Members then connect again. Only when they have done so does the Owner return to **Organization settings > Connectors** and remove each custom connector that points at the old domain.

The Owner's final action is archiving, after the old install has stopped. In the three-dot menu of the tunnel with the old domain, the Owner selects **Archive**. It can't be undone. There are no connect or setup tokens on this tunnel to revoke beforehand, and deleting the old install's credentials follows as the last step.